`{ "name": "web_fetch", "enabled": false }` and `{ "name": "web_search", "enabled": false }` each disable one web tool in Claude Managed Agents (beta `managed-agents-2026-04-01`). They are separate items in the `configs` array of the `agent_toolset_20260401` entry, so turning both tools off takes both objects. Setting `enabled` to true on either tool is appropriate only when the job as described needs the web. An agent built for a general-purpose or open-ended job keeps the two of them off.

```json
"configs": [
  { "name": "web_fetch", "enabled": false },
  { "name": "web_search", "enabled": false }
]
```